A 400 comes back when a request uses async tools with a model that does not accept them. One use is enough to trigger it: including the `wait_20261101` tool, sending a `tool_result` with a `status` of `running`, or sending later results for the same tool call. The Anthropic Terraform provider shows which models accept these features through the `supported` flag of `capabilities.async_tools` in its `anthropic_models` data source.

```hcl
data "anthropic_models" "async_check" {}

output "accepts_async_tools" {
  value = { for m in data.anthropic_models.async_check.items : m.id => m.capabilities.async_tools.supported }
}
```